`match` is the part of an Anthropic federation rule that a Google Cloud workload's identity token must satisfy before Workload Identity Federation (WIF) returns a Claude API access token. Lock it to the narrowest scope the use case permits: an exact `sub`, a pinned `email` and a pinned `audience`.

```json
"match": {
  "audience": "https://api.anthropic.com",
  "claims": {
    "sub": "104892101234567890123",
    "email": "inference-worker@my-project.iam.gserviceaccount.com"
  }
}
```

On Google Kubernetes Engine (GKE), pin the project as well. For tokens requested with `format=full`, a `condition` such as `claims.google.compute_engine.project_id == "my-project"` does this.